**Filtering user profiles by `enforcement_status[]=restricted` gives me everyone Anthropic has acted on, right?**

That misses the banned ones. A Claude Platform user profile is `restricted` only when none of its open enforcement actions is a ban, and it is `banned` when a ban is open. To find every profile with an open action, list your user profiles with both values:

```
enforcement_status[]=restricted
enforcement_status[]=banned
```

Request further pages until `next_page` is `null`. When you care about a single end customer, skip the list and retrieve that profile with `GET /v1/user_profiles/{id}`, then read `enforcement_status` and `enforcement_actions`. On Claude Platform on AWS, those two fields don't always report actions.